Replacing an MCP server's authorization token midway through a stopped Claude turn is permitted, since the tokens in `mcp_servers` may differ on the continuing request. So may `thread`, `service_tier`, `stream`, `max_tokens`, `server_timeout_minutes`, the `thinking.block_binding` setting and `cache_control` (not its top-level value on a thread continue request), plus the appended blocks and the resumption token. Resumable Messages, in beta on the Claude API, fixes everything else, including complete blocks, beta headers and the user profile. It makes exceptions for the newest `container` ID and for changes documented for refusals, fallback and other features.